Captions in the QuickDesign workflow are produced after generation by automatic speech recognition, rather than being drawn into the frames by the video model; the skill's generation prompts even say "No subtitles or on-screen text." To give a finished English video karaoke-style captions, Claude runs:

```bash
quickdesign video subtitle ./final.mp4 --style tiktok --language en -o ./final-subbed.mp4 --wait
```

The QuickDesign CLI skill covers this `video subtitle` command in `references/auto-subtitle.md`.